**Returning to a conversation without the wait**

Two delays were removed from picking up an earlier Claude Code conversation on September 10, 2026. SessionStart hooks stopped holding back the display, so the conversation showed up right away. Sending the first message also stopped triggering a re-read of the entire transcript. These gains shipped in version 2.1.268 and applied to sessions started with either of these flags:

```
claude --resume
claude --continue
```